While Claude Code refactors a reporting script, Omar reads email in another window. The data analyst has taken to setting a kitchen timer so that he remembers to check back, and twice he has returned to find the work paused on a question about whether a command may run.

An audible signal replaces the timer. Claude Code's `preferredNotifChannel` setting, given the value `"terminal_bell"`, rings the terminal bell for notifications. Those include a finished task and a waiting permission prompt, the two moments Omar keeps missing. He adds the key to his personal settings file, `~/.claude/settings.json`:

```json
{
  "preferredNotifChannel": "terminal_bell"
}
```

Settings in that file apply to every project he opens, so the bell rings whether he is working on the reporting script or in another repository.